Context management counts as one of Claude's capabilities on Claude Platform. Its place is the Features overview, the page for browsing everything that Claude offers, where it is listed together with tools and structured outputs. Those three do not exhaust the list, since the overview includes more capabilities. Context management belongs to the material that a developer explores once the basics of the Messages API, such as multi-turn conversations and system prompts, feel comfortable.